An agent can ask the user to settle an open decision and keep building the parts that don't depend on the answer. It can post a status note without treating the note as a place to stop, and when it catches itself offering to wait it can move to the next piece of the task. Risky or destructive actions still need confirmation. That balance is what the "Finishing work" system prompt text asks of Claude Fable 5.2, including this passage:

```text
While status notes are welcome, as is clarifying with the user on open decisions, carry on with work that does not depend on the user's answer without unnecessary stops.
```